The UUID that identifies an organization appears in two places: the Organization settings page of the Claude Console, and the output of `ant auth status` in the Anthropic CLI once the user has logged in. The beta Anthropic Terraform provider must be given this value when it targets the Claude API, and nothing except the provider block sets it. Declare a variable, supply it with `TF_VAR_organization_id`, and assign it to `organization_id`:

```hcl
variable "organization_id" {
  type = string
}

provider "anthropic" {
  organization_id = var.organization_id
}
```